At a logistics company, Henrik administers an internal assistant that began with two backend connections and now has dozens. On startup it pulls in the full description of every operation from every backend, although a typical conversation touches only a few.

The basic approach in the Model Context Protocol (MCP) is what his assistant already does: the AI application fetches the available tools from all connected MCP servers with `tools/list` and merges them into a unified tool registry that the language model can access. That loads every tool upfront.

For clients that federate many servers, meaning that they bring a large number of servers together, there is another option called progressive tool discovery. Such a client can use it rather than loading every tool at the start. It is a choice that MCP clients can make, and Henrik's many-server setup is the case that it applies to.